Livestorm's plugin in the Claude marketplace works with past webinars as well as upcoming ones. For sessions that already ran, it can pull three kinds of data: attendance, chat and contact information. The listing gives two purposes for retrieving that data, namely measuring the impact of an event and feeding the results into the user's own workflows.